A DevOps engineer is handed a colleague's meeting-event listener to deploy. The colleague copied it from a Zoom plugin guide, and the engineer needs to know which libraries to install and which settings to supply.

That listener is the Node.js WebSocket example in "Retrieve Meeting Details and Subscribe to Events", part of the Zoom plugin in the anthropics/knowledge-work-plugins repository. It uses two packages, `axios` for HTTP requests and `ws` for the WebSocket connection:

```javascript
const axios = require('axios');
const WebSocket = require('ws');
```

It reads four environment variables:

- `ZOOM_CLIENT_ID` and `ZOOM_CLIENT_SECRET`, which are joined with a colon and base64-encoded for the token request's Basic header.
- `ZOOM_ACCOUNT_ID`, sent as `account_id` in the token request body.
- `ZOOM_WEBSOCKET_SUBSCRIPTION_ID`, placed in the URL for `wss://ws.zoom.us/ws`.

The subscription ID is obtained during the one-time setup in the Zoom Marketplace portal.